A two-person team running a recipe-planning web app wants users to log in with the Claude account they already have, and the launch plan treats that login as a finished, stable dependency. The feature that fits is Sign in with Claude on Claude Platform, but the plan needs to account for its status. Signing in with Claude is a Beta Service, meaning prerelease software provided under the developer's agreement with Anthropic, such as the Commercial Terms of Service, and the Service Specific Terms. Its endpoints, parameters, and behavior can change during the beta, and it might not be suitable for production use. The team should therefore expect that code calling an endpoint such as `https://auth.claude.com/v1/oauth/revoke` may need updating, and should weigh the beta status before making this the login that the whole launch depends on.